**Budget meeting minutes: cutting spend on a Claude Haiku 5.5 coding agent**

**Proposal 1: hide the thinking.** Rejected. Claude Haiku 5.5 already defaults `thinking.display` to `"omitted"`, as do Claude Opus 4.7, 4.8, 5, 5.5 and 5.6, Sonnet 5, 5.5 and 5.6, Fable 5, 5.1 and 5.2, and Mythos 5, 5.1, 5.2 and Preview. No thinking text comes back unless another value is set, and `display` doesn't affect billing.

**Proposal 2: lower effort.** Adopted. In the Claude API, `thinking` determines whether Claude uses thinking blocks, while `output_config.effort` determines the work put into the full response. Reducing effort is the control for cost and latency, and it scales thinking down along with the rest.

```json
{
  "model": "claude-haiku-5-5",
  "max_tokens": 12000,
  "output_config": {"effort": "low"}
}
```

**Proposal 3: cap the whole run with `max_tokens`.** Amended. `max_tokens` is a hard ceiling that thinking and text share, but in a tool loop it applies to one request at a time. A 30-step run gets the 12,000 limit 30 times. The team keeps it as the per-request ceiling and adds a task budget as the target for the entire agent loop.

**Question raised:** does compaction follow different settings? No. The summary call from `compaction` (on demand) or from a `compact_20260112` edit (at a token threshold) uses the request's `thinking` and is bounded by `max_tokens`, so the ceiling shouldn't be set too low for a summary.